While reviewing a pull request, Tomasz, a backend developer at a travel agency, finds a colleague's validation rule that rejects any skill identifier that lacks a fixed length and pattern. He wonders whether the rule will keep working.

It may not. The `anthropic_skill` data source in the Anthropic Terraform provider (`anthropics/anthropic`, in public beta) reads a skill and carries its identifier in two places. The optional `skill_id` argument is the value that a configuration supplies, and the read-only `id` attribute is the value that the data source returns. Each is a String that uniquely identifies the skill, and for both the format and length of IDs may change over time. A strict check could therefore reject a valid ID later. Tomasz asks for the rule to be removed and the value passed along unchanged:

```hcl
output "skill_identifier" {
  value = data.anthropic_skill.itinerary.id
}
```